Can a developer skip the dedicated container, the domain allowlist or human confirmation because Anthropic already guards against planted commands? No, those precautions stay important. What Anthropic adds for supported models such as Claude Opus 5.5 is training to resist such commands, plus an automatic scan of tool output like screenshots. A flagged instruction leads the model to verify that it came from the developer before acting on it. The scan is performed by the prompt injection classifiers of the computer use tool.